# The two parts of `SKILL.md`

`SKILL.md` is the required file in every Agent Skills directory, and its layout has two parts in a fixed order. YAML frontmatter comes first; this is the block of fields, such as `name` and `description`, placed between `---` lines at the top. Markdown content follows the frontmatter and carries the skill's instructions. The Agent Skills specification makes this arrangement a requirement: the file must contain the YAML frontmatter followed by the Markdown content.